**What format does `/write-spec` produce?**

Markdown with clear headers. The write-spec skill in Anthropic's product-management plugin, invoked as shown below, instructs Claude to write the feature spec or product requirements document (PRD) that way and to keep it scannable.

```
/write-spec $ARGUMENTS
```

The skill sets a specific test for scannability: busy stakeholders should be able to get the gist by reading just the headers and the bold text. The headers and bolded phrases therefore have to carry the main points for someone who skips the paragraphs.